Screenshots, mouse movement and keyboard input on a desktop are what Claude gets from the computer use tool. Navigating to webpages, reading them and interacting with them in a browser environment of your own is covered by the browser use tool. In both cases you can supply the browser or desktop yourself and attach it through classes in Anthropic's Python and TypeScript SDKs, known as the browser and computer use SDK toolsets.